Finished files are one of the ways Claude returns work in the new Claude experience, where Claude Cowork and chat share one conversation. Claude can create documents, spreadsheets with working formulas, and presentations that open in PowerPoint. A user can download them and use them anywhere, or ask Claude to keep refining them. Claude can also build charts, diagrams, and interactive visuals right in the conversation.